**Q: First week with the Messages API here. My app has to call an MCP server on our private network. Can I just start using a tunnel, or is there a gate?**

There is a gate. Your app belongs to the Claude Platform side of MCP tunnels, which serves apps and agents that you build with the Messages API or Managed Agents. On Claude Platform the feature is in research preview, and you must request access to the preview before you can use it.

The tunnel itself gives Claude a path to your private Model Context Protocol (MCP) server over connections that start inside your network. If the server were already reachable from the internet, you would use the Messages API MCP connector directly instead.